**The `admin_request_created` activity for connectors**

`admin_request_created` is recorded in the Compliance API's Activity Feed when a member of a Claude Enterprise organization asks for a connector in claude.ai. The member is the actor, and `request_type` is `enable_connector`. The activity doesn't name the connector. Requested connectors can be listed through the beta Connectors API at `GET /v1/organizations/connector_requests`.